`catalyst-calendar` is an equity-research skill in Anthropic's anthropics/financial-services repository, and one of its four catalyst categories is industry events. Under that category it tracks major conferences, noting the dates and which companies are presenting. It also covers trade shows and expos, regulatory comment periods or rulings, and industry data releases, for which monthly sales and traffic are given as examples.